**Q: Did Anthropic ever bring the new version of Claude projects to business plans, or is that still coming?**

It has arrived, in beta. On November 30, 2026, Anthropic announced that the redesigned Claude projects experience is in beta on the Team and Enterprise plans. The idea of the redesign is that each project gives the user one conversation for work that would otherwise take several chats. Anthropic describes the range of that work as running from research and documents to code. Its one-line summary of the release reads: "Start one conversation, and Claude runs the work in parallel threads."